**Workshop lab sheet: credentials, a Go setup and a Java request on Amazon Bedrock**

Participants bring an AWS account with programmatic access configured. The lab uses Claude on Amazon Bedrock's `bedrock-runtime` endpoint.

**Part 1, everyone.** Install the AWS CLI; version `2.13.23` is the oldest accepted. Enter credentials through the AWS configure command. If you don't have them at hand, the AWS dashboard shows them under **Command line or programmatic access**. Run `aws sts get-caller-identity` to verify them before moving on.

**Part 2, Go track.** Fetch the Bedrock package of Anthropic's Go SDK:

```bash
go get github.com/anthropics/anthropic-sdk-go/bedrock
```

Anthropic's example that lists available models relies on AWS's own Bedrock client, so anyone trying it also runs:

```bash
go get github.com/aws/aws-sdk-go-v2/service/bedrock
```

**Part 3, Java track.** With version 2.x of `anthropic-java` and `anthropic-java-bedrock` in the build, send one message to Claude Opus 4.6 and print the text of the reply:

```java
import com.anthropic.client.AnthropicClient;
import com.anthropic.client.okhttp.AnthropicOkHttpClient;
import com.anthropic.bedrock.backends.BedrockBackend;
import com.anthropic.models.messages.MessageCreateParams;
import com.anthropic.models.messages.Message;

void main() {
    AnthropicClient client = AnthropicOkHttpClient.builder()
        .backend(BedrockBackend.fromEnv())
        .build();

    MessageCreateParams params = MessageCreateParams.builder()
        .model("global.anthropic.claude-opus-4-6-v1")
        .maxTokens(1024L)
        .addUserMessage("What is the capital of France?")
        .build();

    Message response = client.messages().create(params);
    response.content().stream()
        .flatMap(block -> block.text().stream())
        .forEach(textBlock -> IO.println(textBlock.text()));
}
```

Two lines make this a Bedrock call. The builder receives `BedrockBackend.fromEnv()` as its backend, and the model is identified as `global.anthropic.claude-opus-4-6-v1`. The request itself goes out through `client.messages().create(params)`, limited to 1024 tokens by `maxTokens(1024L)`.